**I thought the browser console on a self-hosted Claude Managed Agents server only lists sessions begun by clicking Start session. Is that so?**

No. To open any other session, including one that an application started through the API, select **Sessions** in the console's sidebar and then select the session.

What you can open there depends on your role. Administrators see everything on the server. People with the `developer` or `user` role see only the sessions they created under their own sign-in. A session that an application created with the server API key appears only to administrators, so a developer looking for that kind of session won't find it under **Sessions**.